**Briefing: Claude Marketplace additions, November 4, 2026**

**What was announced.** Anthropic posted an entry in the Claude changelog on November 4, 2026, titled "Claude Marketplace adds agents and products for security, creative, and productivity work." It reported new partner listings in four areas: security, developer infrastructure, creative, and productivity. With those additions, the marketplace held over 25 partner agents and products. The entry was filed under the product Claude and the feature Plugins, and it listed two account types, Enterprise and API.

**What Claude Marketplace is.** Anthropic describes it as the place "where teams find partner tools and services to get more from Claude." A listing in it is an agent or product offered by a partner.

**Security listings.** Of the four areas, security had the longest list of named newcomers, with five:

- Chainguard
- Checkmarx
- Cyera
- Rubrik
- Tanium

Anthropic introduced the names with the words "New listings include," so these five should be read as the security partners that it named, which may not be every security listing in the marketplace.

**Paying for listings.** Enterprise customers can apply committed Anthropic spend toward the partner agents and products, under two conditions. The customer has to be eligible, and only a portion of the commitment can be applied. An eligible enterprise weighing one of the five security listings could therefore put part of its commitment toward it.